Teams building their first agent on Claude will skip weeks of trial and error by using Anthropic's commerce blueprint, according to one company that ran it. Its engineers hit no blockers, and setup matched the documentation exactly. They also recognized the practices the blueprint bakes in, tool iteration limits and prompt caching among them, from developing their own agent. The company is Zomato, quoted in the Anthropic article "Building commerce agents with Claude."